# Reading a thread listing line by line in Claude Managed Agents

This Python SDK snippet prints the threads of a multiagent session in Claude Managed Agents (beta). A session thread holds the activity of one agent.

```python
for thread in client.beta.sessions.threads.list(session.id):
    agent = thread.agent
    label = agent.type if agent.type == "advisor" else agent.name
    role = "primary" if thread.parent_thread_id is None else "child"
    print(f"[{label}] {role} {thread.status}")
```

Suppose a travel-planning session, with agents named by its developer, prints:

```
[planner] primary running
[flights] child running
[hotels] child idle
[advisor] child idle
```

**`planner`** is the primary thread, which the list includes. It alone has an empty `parent_thread_id`: `null` in the API, `None` in Python and Rust, `nil` in Ruby, `Optional.empty()` in Java, `""` in Go. It does not count toward the limit of 25 child threads at a time.

**`flights`** occupies one of the 25 places.

**`hotels`** occupies a place too, since idle children count until archived. What `user.interrupt` would do here depends on why the thread stopped. With `end_turn` or `budget_reached`, nothing happens. With `requires_action`, each pending tool call is closed with "Tool execution was interrupted before completion. Please retry." and `session.thread_status_idle` is re-emitted with `stop_reason: end_turn`, without sampling the model.

**`advisor`** is labeled from `agent.type` rather than `agent.name`. Advisor consultation threads are exempt from the limit, as are a workflow run's threads.

The call has no filter, so threads of any status come back. An interrupt naming a terminated thread fails with a 400 error. To narrow the list, repeat `statuses[]` in the request: `?statuses[]=running&statuses[]=idle`.